Oren maintains a language school's Android app, where tutors hold group lessons over Zoom. A toolkit upgrade is coming, and he is worried that named constants his code relies on could be called something different in the new version.

That risk appears in the partner-built Zoom plugin for Claude. Its Android Meeting SDK skill describes a training/coaching session app, and one of the scenario's three points is that the app "Uses migration-safe handling for renamed SDK enums across upgrades." An enum is a fixed set of named values in code, and the point exists because Meeting SDK enums can be renamed between versions. Migration-safe handling means writing the app so that such a rename is accounted for when it moves to a newer SDK. For Oren, the step is to make enum renames part of his upgrade work.